**Do I need to reconnect or erase text when a stream falls back?**

*I'm rendering Claude API output live with the server-side fallback beta. If the model refuses mid-answer, do I open a new stream and wipe what's on screen?*

No reconnect is needed, because the retry continues on the stream you already have open. The API also withdraws nothing: every event you've received stands.

Your parser does need to handle the `fallback` block, which marks the switch to another model. It arrives as a `content_block_start` followed by a `content_block_stop`, with no deltas between them. Code that waits for a delta before it registers a block will miss the handover, so pick the block up from its start event and keep reading for the fallback model's content.